TTFT, short for time to first token, tells a Claude API developer how long a request waits before its response starts. The clock begins when the request is sent and stops at the first token of any kind, so a thinking token ends it just as a text token would. Two parts add up to the figure: a floor that depends on the model, and the time spent reading whatever part of the prompt isn't cached.